The Converse API and the InvokeModel API are the two APIs on Amazon Bedrock's `bedrock-runtime` endpoint, and each of them offers Claude's PDF support. This sets PDF support apart from some other Claude features on the same endpoint. Compaction on demand (beta), for instance, requires InvokeModel and cannot be used through Converse, while a request that gives Claude a PDF can go through either API.